LZ Virtual Mail, which lets LegalZoom Virtual Mail account holders manage postal mail in Claude, lists tools for organizing mail and changing its state. On its Claude Marketplace page these include `apply_mail_items_tags`, `create_mail_item_tag`, `delete_mail_item_tags`, `move_mail_items`, `mark_mail_items_read`, `mark_mail_items_unread`, `cancel_mail_items_scan` and `cancel_mail_items_shred`. Some features depend on the user's account, plan, verification status and the actions available for each mail item.